# When Claude Code asks, refuses or waits: permissions in 2.1.339

Auto mode in Claude Code relies on a safety check, and version 2.1.339 changed what happens when that check can't run. In more cases than before, auto mode now asks the user instead of refusing. This covers actions and also new hosts that sandboxed commands try to reach.

The release announced that auto mode's built-in safety check is ending. Sessions that connect to Anthropic directly or through a gateway, and that don't get the server-side check replacing it, now show a warning to that effect. A second warning, for sessions connected directly or through a gateway, describes what will change for hooks that edit tool input after the built-in check ends.

One question disappeared. Auto mode used to ask once before its first read outside the working directories, and 2.1.339 removed that question. The setting `permissions.blockReadsOutsideWorkingDirectories` still blocks such reads.

Timing changed for permission prompts and questions in general. While the user has an unsent message, they wait. To answer, the user sends the message, clears it, or stashes it with Ctrl+S.

Network hosts also matter for HTTP hooks. The way these hooks are sent changed in two setups with the Bash sandbox on: behind a company proxy, and on self-hosted runners using `--proxy-authorization-*`. In either setup, each hook's host should appear in `sandbox.network.allowedDomains`.